**`temporarily_unavailable` compared with `expired`**

`temporarily_unavailable` and `expired` are `reason` values in `usage.fallback_credit`, the redemption outcome of Claude Platform's fallback credit (beta), and they call for different responses. The first means the credit token from the refusal couldn't be checked, so the same request should be sent again. The second means that the 5 minutes are over or that a single-use token can't be used, and redemption is no longer possible. Two further values, `reprice_unavailable` and `not_enabled`, report a request served without credit. They show up in `strict` and `best_effort` mode alike and leave nothing to change.